**Choosing a beta header for fallback credit**

Fallback credit, in beta on the Messages API, lowers the cost of retrying a refused request on a different model: the refusal carries a `fallback_credit_token`, and your retry sends it back. The header that turns this on depends on where the code runs. These questions settle the choice.

*Does the code run on several clouds?* Pick `fallback-credit-2026-07-01`. Every platform that supports fallback credit accepts it, so a single value serves all deployments. The earlier-dated `fallback-credit-2026-06-01` is accepted on every supporting platform too.

*Is the target Amazon Bedrock, Amazon Bedrock (bedrock-runtime) or Claude Models on Google Cloud (Google managed)?* Two choices exist on these three platforms, `fallback-credit-2026-07-01` and `fallback-credit-2026-06-01`, and one of them is required.

*Do requests already send `server-side-fallback-2026-07-01` or `server-side-fallback-2026-06-01`?* Either header also enables fallback credit on the Claude API, Claude Platform on AWS, Claude Models on Google Cloud (Anthropic managed) and Microsoft Foundry. Neither is listed as a fallback credit header for the two Amazon Bedrock offerings or for the Google managed offering.

*Is the target simply described as "Google Cloud"?* Find out who manages it. Claude Models on Google Cloud (Anthropic managed) takes the `fallback-credit-*` headers and the `server-side-fallback-*` headers, each dated 2026-07-01 or 2026-06-01. Claude Models on Google Cloud (Google managed) lists just the `fallback-credit-*` pair.

Whichever header you select, send it on the original request and again on the retry.